**Decision guide: where to find a value in a `BetaMessage` (Anthropic C# SDK, beta)**

`BetaMessage` is the response type of `client.Beta.Messages.Create`. The right accessor depends on what the code is looking for.

**If the target is a block of the reply,** iterate `resp.Content`. It is an `IReadOnlyList<BetaContentBlock>`, and each element is a union that must be narrowed to its concrete type with a `TryPick*` method. Eighteen variants exist: `Text`, `Thinking`, `RedactedThinking`, `ToolUse`, `ServerToolUse`, `WebSearchToolResult`, `WebFetchToolResult`, `AdvisorToolResult`, `CodeExecutionToolResult`, `BashCodeExecutionToolResult`, `TextEditorCodeExecutionToolResult`, `ToolSearchToolResult`, `McpToolUse`, `McpToolResult`, `McpToolListing`, `ContainerUpload`, `Compaction` and `Fallback`. The method name is `TryPick` plus the variant, as in `TryPickToolUse`.

**If the target is an argument of a tool call,** narrow to `BetaToolUseBlock` first and then read `Input`. That property is an `IReadOnlyDictionary<string, JsonElement>`, so a lookup by key yields a `JsonElement`, and an extractor method turns it into a C# value:

```csharp
if (block.TryPickToolUse(out BetaToolUseBlock? tu))
{
    int a = tu.Input["a"].GetInt32();
    string s = tu.Input["name"].GetString()!;
}
```

**If the target is how many input tokens a context edit cleared,** leave `Content` alone. Metadata about context edits sits on its own field, `BetaMessage.ContextManagement`. The field is nullable, so it needs a test before its `AppliedEdits` are read:

```csharp
if (resp.ContextManagement is { } ctx)
{
    foreach (var edit in ctx.AppliedEdits)
        Console.WriteLine($"cleared {edit.ClearedInputTokens} tokens");
}
```